`bedrock-runtime` and `bedrock-mantle` are the two Amazon Bedrock endpoints that serve Claude models. The first exposes the `InvokeModel` and `Converse` APIs and encodes streams in AWS event-stream format. The second, documented under the name Claude in Amazon Bedrock, exposes the Messages API at the path `/anthropic/v1/messages` and streams with SSE. A developer working with either one needs to match both its API and its streaming format.